The in-car assistant for a camper van rental company carries a huge system prompt: appliance instructions, return rules and troubleshooting steps. It uses Claude Opus 4.8 with adaptive thinking enabled through `thinking: {type: "adaptive"}`. Renters asking where the water tank switch is wait longer than they should, because the model thinks first.

Large or complex system prompts can lead Claude Opus 4.8 to think more often than a developer would like. Since the triggering of adaptive thinking is steerable, guidance in the prompt can rein it in:

```text
Thinking adds latency and should only be used when it will meaningfully improve answer quality — typically for problems that require multistep reasoning. When in doubt, respond directly.
```

The developer then measures the change's effect on performance, checking hard troubleshooting questions alongside the simple ones.